A nightly check at a game studio has started failing with a 404 for one Slack attachment. Diego, the on-call engineer, confirms that the identifier has the right prefix and was copied correctly.

The check calls Get Bundle Target, a beta Claude Tag endpoint of the Claude API: `GET /v1/organizations/claude_tag/bundles/{bundle_id}/targets/{target_id}`. A Bundle Target is one Bundle attached to one Slack channel or workspace. The endpoint returns 404 in two cases that fit Diego's symptom:

- `target_id` identifies a Bundle Target that belongs to a different Bundle than the one in `bundle_id`.
- The Bundle Target was detached.

Diego should first verify that the `capp_` and `btgt_` values in his configuration belong together. If the pair is right, a detachment would explain the 404. List Bundle Targets returns Bundle Target identifiers to compare against.